**Set and Remove Plugin Installation Setting**

Set Plugin Installation Setting and Remove Plugin Installation Setting share one path in the Claude platform's beta organization Plugins API:

```
POST /v1/organizations/plugins/{plugin_id}/installation_settings/{target}
DELETE /v1/organizations/plugins/{plugin_id}/installation_settings/{target}
```

An installation setting says which members an organization-owned Plugin is for. POST sets or changes it for the whole organization or for one RBAC Group. DELETE removes the Plugin's own setting for that target.